"We probably just forgot about it," says a technician at a salmon farm, looking at an unexplained credential on Claude's connection to the feed-schedule server. Forgetting alone doesn't excuse it.

The Claude Enterprise MCP tunnel check allows for an unrecorded certificate authority (CA) only when three conditions are all true:

1. A case for an additional CA applies: a replacement failed or is unfinished, a CA was lost, a previously connected install prints nothing or a fingerprint missing from **Certificates**, or the team returned to the old CA.
2. A running proxy might still serve that CA.
3. No record of its fingerprint exists.

Such a CA, old or new, accounts for one certificate in the Owner's comparison. The Owner then revokes no certificate on the tunnel, contacts the Anthropic account team, and still checks the tokens. At the farm no such case applies, so the exception is unavailable.